While testing a Model Context Protocol (MCP) server for a library's catalogue notes, a volunteer developer realizes that someone will eventually ask for an ID that doesn't exist. He starts sketching a custom format for reporting the failure from inside his tool function.

The MCP Python SDK makes that unnecessary, because error handling in its tools fits in with ordinary Python exceptions. When a request can't be satisfied, the tool function raises one, as any other Python function would. For a missing document, a check at the top of the function is enough, where `docs` is the dictionary of documents and `doc_id` is the tool's argument:

```python
if doc_id not in docs:
    raise ValueError(f"Doc with id {doc_id} not found")
```

The same two lines serve both a tool that reads documents and a tool that edits them, and the message names the ID that couldn't be found.